Office guests, warehouse scanners and engineering laptops all share one internal network at Samir's company. He has just finished the quickstart for a server that gives developers company sign-in to Claude Code, and he assumes it answers engineering machines only.

It answers more than that. The server is a Claude apps gateway, a self-hosted service between Claude Code clients and the model provider, and with the minimal quickstart configuration it serves any client address. That configuration binds `listen` to host `0.0.0.0` on port `8080` and contains no address restriction. Its `oidc.allowed_email_domains` setting rejects id_tokens from outside the organization, which is a check on who signs in rather than on where a request comes from.

To limit which addresses the gateway serves, Samir sets `access_control` in `gateway.yaml`.